Turning off Anthropic Human Review is something an Organization Admin in the Claude Console can do after one particular action on Claude Platform: accepting the terms for Enterprise Frontier Safeguards (EFS), which is in beta. The same acceptance that gives the organization access to EFS is what enables the admin to switch that review off.